**Am I right that the DCF command in the anthropics/financial-services financial-analysis plugin builds the valuation first and pulls peer multiples afterward?**

No, the order is the reverse. The discounted cash flow (DCF) command chains two skills, and the peer work is first. It tells Claude to begin by loading the skill that builds trading comps, meaning the metrics and multiples of comparable public companies:

```
skill: "comps-analysis"
```

Once the comps are done, Claude is told to load the second skill to construct the valuation:

```
skill: "dcf-model"
```

The sequence lets the comps output inform the DCF assumptions. The peer median EV/EBITDA (enterprise value over EBITDA), for example, supplies the range for the terminal exit multiple.